**Zoom Video SDK, React Native: state updates come from events, correct?**

Correct. The Zoom plugin, a partner-built Claude plugin in Anthropic's knowledge-work-plugins repository, describes the React Native wrapper's state updates as event-driven, and two identifiers power them: `useSdkEventListener` and `EventType`. Used together, they are the wrapper's means of keeping app state in step with SDK events. In the usage flow that the plugin's architecture guide lays out, this is the second half: after calling an API on a helper object such as audio or chat, your code handles the event callback and then updates the UI or store.